**I work in finance and I'm curious what people in non-technical departments actually give Claude Cowork. Are legal and finance teams handing over their main job?**

According to Anthropic's post of April 9, 2026, they were not. Functions like operations, marketing, finance and legal kept their core work. What they handed to Claude Cowork was the work that surrounds their most critical tasks. Anthropic's examples of that surrounding work were project updates, collaboration decks and research sprints, and it presented this finding as one of the early signals from companies using Cowork.